Reading Anthropic's benchmark numbers, a developer at an open-source hosting service concludes that giving a coding agent the largest reply allowance makes it worse. The evidence cited: Claude Opus 5.5 solved 75.6% of internal repository tasks with `max_tokens` at 64,000, but 68.9% (at $5.94 USD per solved task, list prices) at 128,000.

That conclusion does not follow. `max_tokens` only cuts off a response, and no Claude Opus 5.5 attempt was cut off at either value, so the cap cannot explain the gap. Each result is a single run.

For Claude Fable 5.2, 2% of attempts were cut off at 64,000 and none at 128,000, where it solved 78.2% at $24.52 USD per solved task. The 128,000 maximum remains the choice when one cut-off attempt is costly; otherwise 64,000 suits agentic work.